A climbing gym's route-setting planner handles "plan the east wall" well. The follow-up, "now the cave," exits at once, because the client replays the session's past events and finds the first request's pause among them.

In Claude Managed Agents, with a session created using `async_tools={"type": "enabled"}`, a `session.status_idle` event whose `stop_reason.type` is `requires_action` means keep reading. Any other idle finishes the turn, as does `session.status_terminated`. Since history gets replayed, record the older idles as seen before sending the new `user.message`. In Python:

```python
for event in client.beta.sessions.events.list(session.id, types=["session.status_idle"]):
    seen.add(event.id)
client.beta.sessions.events.send(session.id, events=[message])

def ends_turn(event) -> bool:  # call only for IDs not already in seen
    if event.type == "session.status_idle":
        return event.stop_reason.type != "requires_action"
    return event.type == "session.status_terminated"
```

Idles mark the end of a turn only. Answer tool calls as their events arrive, because an idle for a waiting call might never come.